For a list of the endpoints in the Zoom Number Management API, the canonical document is Zoom API Hub's OpenAPI JSON:

```
https://developers.zoom.us/api-hub/number-management/methods/endpoints.json
```

An inventory that mirrors this document ships with the Zoom plugin for Claude. In the GitHub repository `anthropics/knowledge-work-plugins`, published by Anthropic, it sits in the `partner-built/zoom-plugin` directory, and its path within the plugin is `skills/rest-api/references/number-management.md`.